**Q: I've been poking around the Zoom plugin in anthropics/knowledge-work-plugins, and I gather the Zoom Phone skill drew on about a dozen Zoom docs pages, with SMS and Smart Embed among them. Have I got that right?**

Yes, the count is exactly 12. The Zoom Phone skill's `references/source-map.md`, the file that records which documentation went into the skill, lists these processed pages:

- Calls and messages: `call-data.md`, `call-handling.md`, `outbound-call.md`, `outbound-sms.md`
- Getting started and building an app: `start.md`, `create-app.md`, `first-app.md`, `integrate-with-zoom-phone.md`
- Smart Embed: `smart-embed.md` and `smart-embed-guide.md`
- Migration: `migrate.md` and `webhook-migrate.md`

SMS appears once, as the outbound SMS page. Smart Embed has two entries, a page and a guide, and migration also has two, one of them devoted to webhooks.